**How do I change Claude's instructions halfway through a chat without throwing away my prompt cache?**

*Our support bot rewrites its system prompt whenever the user switches topics, and our cache hits drop each time. Is there a better pattern on the Claude API?*

Yes. Prompt caching reuses a stored prefix of your request, so the prefix has to match what you sent before. Leave the `tools` array and the top-level system prompt exactly as you first sent them for the whole conversation. When something has to change, append a mid-conversation system message, which is an entry in `messages` with `{"role": "system"}`. The change then lands after the cached prefix. This approach works only on models that support mid-conversation system messages; Claude Sonnet 5, for example, does not.